**Self-test: what Claude Code 2.1.359 touches on your computer**

Decide whether each statement about Claude Code 2.1.359 (January 5, 2027) is true, then read the answer.

**1. On Windows, PowerShell's delete check lets `Remove-Item $env:USERPROFILE` through.**
False. The release extended the check to block `Remove-Item` on `$env:USERPROFILE`, on `$HOME`, and on the variables for system folders.

**2. Claude Code opens `.npmrc` and `.envrc` to collect usage data.**
False from this version on. Earlier versions opened files like these to see whether the repository uses a private package registry or a secrets manager, and 2.1.359 ended that practice.

**3. Claude Code on Bedrock can load skills and plugins from Claude Desktop on the same machine.**
True, with a condition. The release made Claude Code on Bedrock, Vertex, Foundry and gateways also load the plugins and skills that Claude Desktop offers on the same computer, but only once Claude Desktop has 2.1.359 too.

**4. Uninstalling Claude Desktop removes those plugins and skills from Claude Code.**
False. They stay after the uninstall.

**5. A setting can switch this loading off.**
True. Set `syncClaudeAiPlugins` and `syncClaudeAiSkills` to `false`.